**I have lots of LinkedIn connections and no idea who to approach about my job hunt. Can Recruiter BFF sort that out?**

Recruiter BFF has a skill named contacts for this purpose. The plugin's listing in the Claude marketplace says the skill helps you find and use the people who can help your search. It works from your LinkedIn connections export, matching those connections to the companies you're pursuing. For each person, it then picks one next move for you to make.